Failure modes in agentic coding pile up between what an agent generates and what has been proven, and agents already write code faster than any team can review it. Those two observations come from the Datadog team, which built the Temper kernel to verify agent-written specifications. From them the team draws its advice: treat verification rather than generation as the real bottleneck, and put investment into that gap instead of into added throughput.